**Shouldn't a pharma company just move fast and put AI on its hardest scientific decisions first? I assumed that's what Anthropic would recommend.**

No, Anthropic's "Enterprise AI Transformation Guide for Life Sciences" recommends the opposite order. It contrasts life sciences with industries where "move fast and break things" is acceptable and argues that life sciences demands a measured approach. The guide advises starting with lower-risk, high-value applications. Its reasoning is that these early projects build capability and trust before an organization tackles more complex scientific decision support. Complex decision support comes later, after simpler work such as documentation or literature review has laid that groundwork.